**Continuing after `end_turn` with async tools**

Continuing after `end_turn` takes two steps when an async tool call on the Claude API is still running. First, the application waits until one of the running calls has a result to send. No call to the wait tool exists to answer at this point. Second, it sends a `user` message holding the late results, the follow-up `tool_result` blocks. Claude may then call tools or end the turn once more. Despite its `user` role, that message must not be counted as the user approving a risky call.